**I'm new to this and just found the Control your Mac plugin for Claude. Am I right that I'm supposed to simply ask Claude to do something on my computer, like change a setting?**

That's right. The marketplace listing for Control your Mac says: "Try asking Claude to do things on your Mac, like controlling applications or changing system settings." Changing a system setting is one of the two examples that it names, and controlling applications is the other. The plugin handles such requests by executing AppleScript commands using `osascript`, which is its only tool, and the listing describes this as enabling automation of tasks on macOS systems.